**Q: My understanding is that Ultra gives me a bonus 50% for Claude Fable on top of my normal week, so 150% in total. Right?**

No. The 50% figure is a cap on how much of your existing weekly limit Claude Fable models (Fable 5.2, 5.1, and 5) can use at no extra cost. It adds nothing to the limit. Other Claude models draw from the same usage limits, and your combined use can never go past the weekly limit.

This holds on Max, Ultra, premium seats on Team plans, and premium seats on seat-based Enterprise plans. Your usage settings show both your Fable usage and your use of other models, so you can track how the week is being split.